A museum's audio-guide scripts are drafted by a C# utility, and long ones get cut off. The developer copied a colleague's Java idea: spot the cutoff, raise the limit, let the loop go again. In C#, the loop simply ends.

The cause is how the C# SDK tool runner (beta) decides whether to continue. A stop reason is the value on each response that says why Claude stopped. The C# runner loops again after only three of them: `tool_use`, `pause_turn` and `compaction`. Any other value, including `max_tokens`, ends the loop, even when your code has called `SetParams()` or `PushMessages()` to modify state.

For this reason, C# code should change the runner's state only on turns whose stop reason is `tool_use`, and guard for it inside the loop:

```csharp
if (message.StopReason != "tool_use")
{
    continue; // state untouched
}
```